# Handover Note: Maintaining a Claude Tag Domain Sync Service

This note is for the engineer taking over a service that keeps a Claude Tag Bundle's domain entries, its allow and block rules, in line with a configuration file.

**Access.** The Claude Tag API is in beta and works for Claude Enterprise organizations only. The beta header value is `experimental-claude-tag-2026-10-21`. Calls carry an Enterprise Admin API key and the Claude Tag API headers.

**Calls the service makes.** All paths follow `https://api.anthropic.com/v1/organizations/claude_tag/bundles/{bundle_id}`.

1. `GET /domains` fetches the current entries. The list is paginated, so a single response may not hold all of them.
2. `GET /domains/{domain_id}` fetches one entry for comparison.
3. `POST /domains/{domain_id}` changes an entry and returns it. Updates use `POST`.
4. `DELETE /domains/{domain_id}` removes an entry. The response reports the removed ID in `bundle_domain_id`.

**Reading logs.** Error messages and the API reference say "Bundle Domain" where this note says domain entry. An entry in a response is recognizable by `type` set to `bundle_domain` and an `id` starting with `apr_`. Its `bundle_id` shows which Bundle it belongs to.

**Naming across SDKs.** Teams that call the API from different languages see different spellings of the same fields:

| JSON name | SDK spellings |
| --- | --- |
| `match` | `Match` (C#, Go), `request_match` (Rust) |
| `methods` | `Methods` (C#, Go), `http_methods` (Ruby) |
| `read_only` | `readOnly` (Java, PHP), `ReadOnly` (C#, Go) |
| `bundle_id` | `bundleId` (Java), `bundleID` (PHP), `BundleID` (C#, Go) |
| `bundle_domain_id` | `bundleDomainId` (Java), `bundleDomainID` (PHP), `BundleDomainID` (C#, Go) |

Java and PHP differ in the case of the final letter of the ID fields.